# How to Forecast Unlevered Free Cash Flow with the Initiating-Coverage Valuation Reference

These steps follow `valuation-methodologies.md`, a reference file of the initiating-coverage skill in the equity-research plugin of Anthropic's financial-services repository. They lead from revenue to the cash flow that a discounted cash flow (DCF) model discounts.

**Project revenue for 5-10 years.** Work top-down (market size, or TAM, then market share, then revenue), bottom-up (units sold × price per unit), or with a hybrid of multiple drivers. Weigh management guidance and historical growth, industry growth rates and market trends, competitive dynamics and market share evolution, the product pipeline and new market opportunities, and macroeconomic factors.

**Project operating expenses.** Model cost of goods sold (COGS) as a % of revenue. Selling, general and administrative costs (SG&A) are often semi-fixed, so model them as a % of revenue with scale effects. R&D, critical for tech and pharma, is also a % of revenue. Base depreciation and amortization on your CapEx assumptions. EBIT is then Revenue - COGS - Operating Expenses.

**Convert EBIT into cash.**

```
EBIT
× (1 - Tax Rate)
= NOPAT (Net Operating Profit After Tax)
+ Depreciation & Amortization
- Capital Expenditures
- Increase in Net Working Capital
= Unlevered Free Cash Flow (UFCF)
```

**Set the investment lines.** Maintenance CapEx keeps current operations running and is typically 2-4% of revenue. Growth CapEx is what expansion requires. Net working capital (NWC) equals (Accounts Receivable + Inventory) - Accounts Payable, and you can model it as a % of revenue or in days (DSO, DIO, DPO). A rise in NWC uses cash, so it is subtracted.